**Only 20 compliance review notices come back per request, and they're newest first. Can I change either?**

Both are adjustable on `GET /v1/compliance/review/notices`, the List Review Notices endpoint of the Claude API's beta Compliance API. The `limit` query parameter sets how many notices each page holds. It accepts a number between 1 and 100, and 20 is the default you are seeing.

The `order` parameter sets the sort direction, which applies to `created_at` first and `id` second. Use `asc` for oldest first or `desc` for newest first; `desc` is the default. This request asks for 100 notices, oldest first:

```bash
curl "https://api.anthropic.com/v1/compliance/review/notices?limit=100&order=asc" \
    -H 'anthropic-version: 2026-10-21' \
    -H "Authorization: Bearer $ANTHROPIC_API_KEY"
```